Zoom RTMS media types are bitmask values that are combined with bitwise OR, according to the RTMS media-types reference in the partner-built Zoom plugin for Claude. Audio is 1 (event `audio`, PCM audio samples). Video is 2 (`video`, H.264 encoded frames). Screen Share is 4 (`sharescreen`). Transcript is 8 (`transcript`, real-time speech-to-text). Chat is 16 (`chat`, in-meeting chat messages). All is 32 and covers all media types and all events.